The `portfolio-rebalance-review` skill in Anthropic's Claude for Financial Advisors plugin tells Claude to open a review by naming the systems it will pull from and the relevant ones that aren't connected. A system counts as not connected when Claude looked for it and found no tools, never because the advisor says it isn't connected. Claude adds a one-line offer to connect one. That offer never blocks the review: Claude carries on with the best pass the connected systems allow. If the advisor has already said they don't have a given provider, Claude is not to raise it again.